A shell alias or script can bring up a Claude Code tab in VS Code, even when the editor is closed, because VS Code launches before the tab is shown. When the editor is already running, the tab lands in whichever VS Code window has focus. All the alias or script has to do is open one URL for the Claude Code VS Code extension:

```text
vscode://anthropic.claude-code/open
```